To tell whether input or output tokens are closer to running out on the Claude API, compare two response headers. Input tokens left before rate limiting appear in `anthropic-ratelimit-input-tokens-remaining`, and output tokens left appear in `anthropic-ratelimit-output-tokens-remaining`. Each side also reports its maximum for any rate limit period (`anthropic-ratelimit-input-tokens-limit`, `anthropic-ratelimit-output-tokens-limit`) and its time of full replenishment (`anthropic-ratelimit-input-tokens-reset`, `anthropic-ratelimit-output-tokens-reset`).